A researcher who has validated a vulnerability in the `ant` CLI, Anthropic's official command-line interface for the Claude Platform, is asked by Anthropic to report it through a submission form at https://hackerone.com/4f1f16ba-10d3-4d09-9ecc-c721aad90f24/embedded_submissions/new. The request applies to validated vulnerabilities and appears in the SECURITY.md file of the anthropics/anthropic-cli GitHub repository. That file explains that Anthropic runs its security program on HackerOne, the platform that hosts the form.